Joining a team that builds Model Context Protocol (MCP) infrastructure, Aisha is asked to find out why a certain transport idea went the way it did and what was said about it on recent calls. So far she has been scrolling chat history and piecing fragments together.

The MCP Transports Working Group, which evolves how MCP transports frame and deliver messages, keeps this material in its GitHub repository, `modelcontextprotocol/transports-wg`. Two directories matter to her. The `proposals` directory holds proposals and decision records, at https://github.com/modelcontextprotocol/transports-wg/tree/main/proposals. The `meetings` directory holds meeting notes, at https://github.com/modelcontextprotocol/transports-wg/tree/main/meetings. Aisha reads the decision records in `proposals` for the outcome and the notes in `meetings` for what came up on the calls.